**Q: What should go in project instructions for a Claude Code project?**

In Claude Code Projects (public beta), project instructions are the brief each new thread starts from. Cover what the project is for, where work happens (repositories, starting branch, pull request naming), how a thread checks its work before calling it done, what to do when something is missing, and what needs your go-ahead. Sample rules:

```text
- Branch from main and open one draft pull request per thread.
- Before you call work done, run `make test` and `make lint` and paste the summary lines in your final message.
- Don't merge, force-push, or change CI configuration without asking me in the thread.
```

Also tell threads that when they can't reach something, they should say exactly what's missing and stop, without substituting, mocking, or guessing.